To have Claude flag its doubts, a user can write "Tell me what you're uncertain about." To see the logic first, the instruction is "Walk me through your reasoning before giving me the answer," and to invite disagreement it is "Push back if my assumptions are wrong." These three explicit requests were the examples Anthropic offered in February 2026, in its AI Fluency Index report, for the practice it called setting the terms of the collaboration.